**Q: Our people mostly print these reports, so I assumed dark mode is optional for pages built in the Claude for Manufacturing style. Is that right?**

No. The Claude for Manufacturing artifact style requires both light and dark themes on every page, and skipping dark mode is on its list of things not to do. It also asks that the structure of the design tokens, the CSS custom properties for colors and fonts, be followed exactly. A bare `:root` holds the light values. A `prefers-color-scheme` media query is guarded by `:not([data-theme="light"])`. Then `:root[data-theme="dark"]` repeats the values. With that arrangement an explicit toggle wins in either direction, whether the reader forces light or forces dark.